**Counting people per surface**

An IT administrator, Bram, is planning training and needs to know how many employees use Claude Code in the terminal and how many use the desktop app. His survey got few replies.

Claude Code's OpenTelemetry data can supply the count. First he adds the `app.entrypoint` attribute to metrics and events, which marks the surface a session runs on:

```bash
export OTEL_METRICS_INCLUDE_ENTRYPOINT=true
```

Then he counts distinct `user.account_uuid` values per entrypoint on `claude_code.user_prompt` events. If his setup exports only metrics, he does the same count on `claude_code.token.usage`.

The result has gaps that Bram should note in his report. `user.account_uuid` doesn't identify people in Claude Tag channel sessions, and it is missing from sessions with no Claude account.